An apartment maintenance dispatcher closes a ticket as "halted" only after seeing a final event that names the cause. Some tickets never close: a manager approves a plumber visit, and the expected event doesn't arrive.

The dispatcher runs Claude Managed Agents (beta) with async tools, where scripts make the agent's calls. If a turn stops while a call waits for an answer, the thread goes idle with `requires_action`. What follows depends on the stop.

At the budget, the cause does show up later. After the answer, the script continues or the server ends it, and `budget_reached` follows once no script is open. At any other stop, no later idle event has the stop's own reason, so waiting for one is futile. A subagent's thread doesn't terminate in that case, and the agent can continue after an answer or a message.